**Q: I maintain an MCP server SDK with a global limit on in-flight requests. Should `events/stream` count against it like every other method?**

It must not. The MCP Events extension (SEP-3415, created 2026-10-05) requires that server SDKs exempt `events/stream` from any general cap on concurrent requests; the wording is MUST.

The reason is how push delivery works. Each push subscription is a single JSON-RPC request that stays open while the server sends events as notifications, and it does not complete until it is cancelled. Clients may also hold several of these open at once, one for each subscription. Counted against a general cap, each stream would occupy a slot for its whole lifetime, so your limiter has to skip this method.